The **Overview** tab of a Claude Platform OAuth app (beta) lists the app's linked customers in the Claude Console. For usage, open the User profiles page at https://platform.claude.com/customers/user-profiles. Each user profile there has **Requests**, **Tokens** and **Your spend** covering the last 28 days. Clicking a profile lets you view its usage over the last 7, 28 or 90 days.